RFC 5987 extended form is how the Compliance API's file content endpoint for Claude Enterprise states a file name, and it does so for every name, including plain ASCII ones:

```
Content-Disposition: attachment; filename*=utf-8''<percent-encoded filename>
```

Two other headers matter to a download client. `Transfer-Encoding: chunked` is set on every response. `Content-MD5` holds the MD5 digest of the bytes that were served, base64-encoded as RFC 1864 specifies.